`loop.add_signal_handler(signum, task.cancel)`, registered for `SIGINT` and `SIGTERM`, gives a Python `EnvironmentWorker` a clean shutdown. This is the Anthropic SDK worker for Claude Managed Agents self-hosted environments. Cancel the task instead of killing the process: on cancellation the worker stops its in-flight work item and uploads changed memory files before exiting. Await the task inside `contextlib.suppress(asyncio.CancelledError)`.

```python
task = asyncio.create_task(worker.run())
loop = asyncio.get_running_loop()
for signum in (signal.SIGINT, signal.SIGTERM):
    loop.add_signal_handler(signum, task.cancel)
with contextlib.suppress(asyncio.CancelledError):
    await task
```